**Default tool streaming versus fine-grained tool calling**

Default tool streaming in the Claude API buffers Claude's tool arguments and validates each top-level key-value pair before sending it. For most applications this behavior is adequate. Fine-grained tool calling is the alternative for cases that need extra responsiveness: it delivers chunks as fast as Claude can generate them. It does so by disabling validation, which leaves invalid JSON for the application to handle.